**Who sets the goal when people and agents work together**

On a team that includes an AI agent, choosing the overall goal is the humans' job, and the agent's part is to help reach it. The goal should be ambitious and stated so that it can be measured. It also has to exist in writing, pinned somewhere the agent is able to see it. Claude Academy's checklist for human-agent teams refers to this goal as the north star.